Developers who want a Claude Fable 5.1 coding agent to finish sooner on average, without giving up quality or paying noticeably more, can change how it delegates. When the delegating (lead) agent is allowed to carry on during the time its subagents are busy, coding tasks complete faster on average at similar quality, similar token usage and similar cost. The change that produces this result is non-blocking delegation to subagents.